**"My SDK runs tools, so can it summarize history itself?"**

A PHP or C# developer on the Claude API might assume so, but running tools and compacting on the client are separate capabilities. Five SDKs have the first without the second: C#, Go, Java, PHP, and Python from v1.0 onward. The missing piece is the beta option `compaction_control`. Runners in those languages can use server-side compaction at a token threshold in its place.